**A long job that behaves differently in CI**

A data engineer has Claude Code start a lengthy import in the background. On her laptop terminal it runs for as long as it needs, but the same job in her CI pipeline meets a time limit. She suspects a configuration mistake.

The difference is intended. Claude Code 2.1.288 changed the background command time limit so that it applies only in unattended sessions. Those are sessions run with `-p`, through the Agent SDK, in CI, or in the cloud. Terminal, desktop app and VS Code sessions have no limit.

Her laptop run is a terminal session, so no limit applies, while her pipeline counts as unattended and keeps it. Running `claude` with `-p` also counts as unattended. To run the import without the limit, she can use a terminal, desktop app or VS Code session.